**The `pptx` Skill in a full Python request**

`pptx` is the identifier of Anthropic's PowerPoint Agent Skill, which creates and edits presentations. The following Claude Python SDK call, where `client` is an initialized SDK client, uses it with `claude-opus-5-6`:

```python
response = client.messages.create(
    model="claude-opus-5-6",
    max_tokens=16000,
    container={
        "skills": [{"type": "anthropic", "skill_id": "pptx", "version": "latest"}]
    },
    messages=[
        {
            "role": "user",
            "content": "Create a presentation about renewable energy with 5 slides",
        }
    ],
    tools=[{"type": "code_execution_20260521", "name": "code_execution"}],
)
```

`container` supplies the Skill, `messages` states the task, and `tools` enables code execution, which Skills require. The model must support the code execution tool.